**`/heapdump` in Claude Code**

`/heapdump [--with-text]` is the Claude Code command for diagnosing high memory usage. It writes two things: a JavaScript heap snapshot and a memory breakdown. The output goes to `~/Desktop`, or to your home directory when that folder doesn't exist. When you report a memory issue, attach only the `-diagnostics.json` file. Don't share the `.heapsnapshot` file, because it can contain your full conversation and your credentials. The command doesn't appear in the `/` menu, so type its full name.